Where did the error go? A vending-machine operator's engineer has deployed a new version of the pods that let Claude read refill data. A new pod fails to start, and the logs she opened say nothing useful.

Her install is a Claude Enterprise MCP tunnel on Helm, and a new pod there logs its startup errors in a container named `check`. That container is the place to look when a fresh pod has trouble starting. Proxy errors, such as `no route for host` or `refused inner TLS handshake`, appear in the proxy's log.

Once she finds the cause and edits a setting, one step remains: apply the change to the install. Helm commands use `values.yaml` and the name `mcp-tunnel`, unless the install has another name, which then replaces `mcp-tunnel`.